# Handover note: covering our EFS application while I'm on leave

**Where things stand.** The vendor of our Claude-based customer support tool asked us to apply to Anthropic for Enterprise Frontier Safeguards (EFS), a beta program. I applied from the vendor's link in the Verification Portal, Anthropic's site for applying to programs. The application's page reads **In review**, which is what appears after a real submission. Had it shown a message that our organization isn't eligible yet, the application would not have been sent, and there would be no decision to wait for.

**What to watch.** Check the application's page regularly. It gives the expected timing of the decision and flags anything that we need to answer or try again. The decision itself comes from Anthropic by email.

**What to keep moving.** We plan to use EFS, so work on the EFS program requirements continues during the review. They can take time to meet, and turning EFS on means confirming them and accepting the terms.

**If the decision lands before I'm back.** The page will show one of four things:

| Page shows | Meaning | Your move |
| --- | --- | --- |
| **Approved**, with **Finish setup** | Setup is open | Proceed to setup |
| **You're approved**, with **Set up organizations** | EFS terms aren't open to our company | Click **Contact support** for EFS |
| **Setup isn't open for this organization yet** | Approved, but this organization can't accept the terms | Click **Contact support** |
| **Not eligible yet** | Not approved, or the approval ended | If the page says when we can reapply, wait and click **Apply again**; otherwise click **Contact support** |